The `resend` skill shares its name with the Claude plugin that contains it, Resend, and is intended for working with the Resend email API. According to its description, it covers sending transactional emails either singly or in batches, receiving inbound emails via webhooks, managing email templates, tracking delivery events, and managing domains.